Can an operator instruction be inserted directly after Claude's own turn in a Claude API `messages` array? Only if that `assistant` message ends in server-tool use. When it ends any other way, the instruction needs a user message in front of it. Whichever message precedes it, the instruction either closes the array or is followed by an `assistant` turn, so a user message cannot come straight after it. These rules govern the mid-conversation system message, written with `role: "system"` and available only on supporting models.